**"Always install the latest SDK" sounds harmless. Any catch when my older Claude code moves to Claude Models on Google Cloud (Anthropic managed)?**

The advice holds, and it has one catch. For Claude Models on Google Cloud (Anthropic managed), you should use the latest release of your language's SDK, whose client for this platform is in beta. The newest major SDK versions, however, send API version `2026-10-21`, and that version rejects some requests that older code sends.

A request that worked under an earlier major version can therefore be refused after the upgrade, even though you didn't touch it. Treat the jump to a new major version as an API version migration: run your existing calls against it and update the ones that get rejected.